# Briefing: credential handling in `ant` CLI code review

The `ant` command-line tool for the Claude Platform lives in anthropics/anthropic-cli, and that repository's REVIEW.md has several rules about credentials. Some mark a change as Important, and others tell reviewers to stay silent.

## Important findings

The `--debug` flag logs request headers in full unless a header appears in `sensitiveHeaders`, a list in `internal/debugmiddleware`. A new request header that carries a credential and is absent from that list is therefore reported.

Credential order is the second concern. When a change alters the order in `getDefaultRequestOptions`, two other places must make the same change: `warnIfMultipleAuthSources`, and `credWinner` in `authStatus`. A change that leaves them behind is reported.

## Patterns that are not findings

Four patterns around authentication are to be left unreported:

- A credential value printed by `ant auth print-credentials`.
- A flag read on the command that declares it, for example `--workspace-id` on `ant auth login`.
- A call to `os.Exit` after a failed credential step in `getDefaultRequestOptions`, whose signature has no error to return.
- Requests made with `net/http` to the OAuth token endpoint through `config.NewTokenHTTPClient()`.

The general part of REVIEW.md adds that reviewers do not report what an application can do to its own process, credentials or telemetry.

## Where missing checks do count

Ordinarily a reviewer neither reports nor suggests a missing runtime check of an API response, a missing runtime type check of input the caller's types cover, or missing client-side validation, whether as an idiom or for robustness. A value that decides a security or permission question is one of two exceptions. The other is a read into an error body that may not be an object, where the read would otherwise throw, though the fields it reads still pass through as-is.